Suppose a team has many thousands of product descriptions to classify with Claude Opus 5.6 and can collect the results asynchronously. Standard requests would cost $4 per million input tokens and $20 per million output tokens. Submitting the work for asynchronous processing halves both figures, to $2 and $10, since the 50 percent discount covers input and output alike. The Claude feature that handles high request volumes this way is the Batch API.